**Q: We've run the On-Call Kit for a while, and nobody amended a playbook last quarter. I suspect that's not necessarily good news. Fair? And what should we track?**

Your suspicion matches what Anthropic's On-Call Kit says in `eval/replay.md`: a quarter with no playbook amendments doesn't mean the playbooks are perfect. The file advises checking whether entries in `lessons.md` are being promoted, because that graduation path may have stalled. For ongoing evaluation it lists three things to track: time-to-first-diagnosis, human-agreement rate and escalation rate. These sit alongside the replay evaluation itself, which grades playbooks against resolved incidents and has a quarterly cadence as a backstop.